Reading the JSON returned for her new assistant, the author of a genealogy-research hobby app spots a block about permissions that she never wrote. She had asked only for ready-made abilities to search the web and read files.

Those abilities come from `agent_toolset_20260401`, the pre-built toolset in Claude Managed Agents (beta). It lets an agent, the reusable configuration behind each session, write code, read files, search the web and more. After creation, the toolset appears in the response like this:

```json
{
  "type": "agent_toolset_20260401",
  "default_config": {
    "permission_policy": { "type": "always_allow" }
  }
}
```

The `default_config` shows the toolset's default permission policy, `always_allow`. That policy applies unless the developer configures one. If she wants anything other than `always_allow` for her app, she has to configure a permission policy herself.